Before shipping a legal-research agent, Omar lists what could go wrong. One item bothers him: if the agent asks for its long history to be condensed and nothing usable comes back, will hours of findings be overwritten with an empty result? He is about to write a backup-and-restore routine for the messages.

The Anthropic TypeScript SDK's tool runner already covers this case. With the `compact-2026-09-04` beta, `runner.compactBeforeNextTurn()` has the runner request a summary and replace its message history with the API's compaction response. When the API returns no summary, the replacement does not happen. The runner logs a warning and leaves the history exactly as it was.

For Omar, this means a scheduled compaction does not guarantee a shorter history, and the logged warning tells him when no summary came back.